**Q: I added a permission rule for `EnterWorktree` and even picked "don't ask again", yet Claude Code still prompts me when Claude moves into a worktree I keep elsewhere on disk. Why?**

That prompt appears whenever Claude uses the `EnterWorktree` tool to enter a path outside the repository's `.claude/worktrees/` directory. Claude Code asks for your approval first, and the move is a substantial one: the session's working directory, its write access, and project configuration such as `CLAUDE.md` and settings all shift to that location.

Neither an `EnterWorktree` permission rule nor "don't ask again" suppresses this prompt. The only thing that skips it is `bypassPermissions` mode.